**Q: When the initiating-coverage skill picks comps, matching on size is the main thing, isn't it?**

Size matters, but it is not the main test. In the Task 3 valuation workflow of the initiating-coverage skill, from Anthropic's financial-services repository, the primary requirement for a comparable company (a peer used for valuation multiples) is that it belongs to the same industry or sector as the company being valued. The workflow lists four further criteria: a similar business model, comparable size, a similar growth profile and similar geographies. Comparable size is judged by market cap and revenue. Of these five criteria, only industry or sector carries the label of primary requirement.